**Cancelling Claude on an Android phone**

Sofia coaches a youth football team and bought Claude Pro on her Android phone to plan training sessions. The season has ended, and she has been tapping around the chat screen looking for a way to stop the payments.

For a Pro, Max, or Ultra plan bought through Claude for Android, the path runs through the app's side menu:

1. Open the side menu.
2. Tap the gear (or your initials or photo) at the bottom.
3. Tap "Billing."
4. Tap "Manage subscriptions."
5. Follow the prompts in Google Play to cancel.

If Sofia had already removed the app from her device, she could follow the Play Store resource "Cancel, pause, or change a subscription on Google Play" instead. Cancelling at least 24 hours before the next billing date avoids a charge for the next period.